The setting says one workspace, and the results come from another. A developer of a ferry-timetable chatbot pointed her saved `ferries` login at the team's new Claude Platform workspace, yet the `ant` CLI still shows the old agents and none of the new ones. She had run only this:

```sh
ant profile set workspace_id wrkspc_01... --profile ferries
```

`ant profile set` changes a profile's config, and it does not rebind credentials that were already issued. Her existing token remains tied to the workspace it was minted for, and the Claude API shows only that workspace's resources. A token for the new target comes from logging in again under the same profile:

```sh
ant auth login --profile ferries
ant auth status
```

The status output shows the active workspace, so she can confirm the change.